For a Claude tool-use loop to play Minecraft, it needs a way to read the game and a way to act in it. The Agent Battle workshop (anthropics/cwc-workshops) supplies both over HTTP, through `GET /state` and `POST /action`, served alongside a mineflayer bot that is joined to a vanilla Minecraft server. Letting people in the audience enter that same server during demos is the stated reason the code is open-source. The component's README titles it "Claude Plays Minecraft — Layer 1: bot server".